**Adding reasoning to an application that already calls tools**

A developer whose Claude API application runs tools over several requests can have a supported model, such as Claude Opus 5.5, reason within that same cycle. Doing so gives the application an added job, since responses bring reasoning blocks that it has to return to the API as the cycle continues. Those are thinking blocks, and the arrangement is called thinking with tool use. Billing follows the usual rules for thinking: new reasoning is charged as output tokens, and blocks from earlier turns that remain in the context are charged as input tokens.